**Q: I keep tweaking my prompts and honestly can't tell if they're getting better or worse. Does Anthropic's Vertex AI course teach how to measure that?**

It does, in the module called "Prompt evaluation". This is the second module of the Claude Academy course "Claude with Google Cloud's Vertex AI". It opens with a lesson on prompt evaluation itself and then covers a typical eval (evaluation) workflow, generating test datasets and running the eval. Two grading approaches get a lesson each: model based grading and code based grading. The module ends with a quiz on prompt evaluation, and the course continues from there into prompt engineering techniques.